Users who watch Claude's thinking scroll by in a streaming application are reading a summary, not the word-for-word reasoning. Thinking is the work Claude does ahead of its answer, and on Claude Platform the text in a thinking block is produced by another model, which condenses the full thinking to its key ideas. No `display` setting exposes the raw version, though the developer still pays for the full thinking. Showing this summarized text as it arrives, with the answer afterward, is the subject of Anthropic's "Streaming thinking summaries" example.